**`row.group.organization_id` and `row.cost.amount` (Python SDK)**

`row.group.organization_id` identifies the child organization behind a cost row, and `row.cost.amount` holds that child's cost in cents. Both come from the cost endpoint of Claude's beta Usage and Cost Analytics API when results are grouped by `organization_id`. The client must use a `read:analytics` key created at the parent organization level. This Anthropic Python SDK call covers October 2026, and children with HIPAA readiness enabled won't appear:

```python
import anthropic

client = anthropic.Anthropic()

rows = client.beta.organization.analytics.cost.list(
    starting_at="2026-10-01T00:00:00Z",
    ending_at="2026-11-01T00:00:00Z",
    group_by=["organization_id"],
    limit=100,
)

for row in rows:
    print(f"{row.group.organization_id}: {row.cost.amount} cents")
```